**Getting more control over how Agent Skills load**

Letting a model read `SKILL.md` directly is simple, but an agent developer may want more from the loading step. Perhaps the agent should ask for user consent or enforce permissions, record activations for analytics, or show bundled resources like `references/*` next to the instructions. It may need structured tags around skill content for identification during context management, or a choice between keeping and removing the YAML frontmatter. All of these are advantages over raw file reads that Agent Skills implementations get from a dedicated activation tool, for example one named `activate_skill`.